A retrieval augmented generation (RAG) system for Claude needs somewhere to keep document embeddings and search them. For a production application, a hosted vector database may be the better choice, according to the Claude Cookbook RAG guide dated July 2, 2024. For its worked example, though, that guide keeps the embeddings in memory, in Python lists owned by a class it defines itself, `VectorDB`. Two lines of the constructor set up that storage:

```python
self.embeddings = []
self.metadata = []
```